Can setup be repeated on a Claude Enterprise MCP tunnel that has already been through it once? Yes, a second run is a recognized fix. One limit is worth checking first: setup can fail when the tunnel is at its maximum of 2 certificate authorities (CAs), a count that includes every unrevoked CA certificate, even one that has expired. The procedure for running setup again is classed as a setup repair, alongside revoking a CA that is no longer in use.